"Too many requests" and "the API is temporarily overloaded" may deserve different messages in a Python chat app built on the Claude API. One `except` clause can produce both: catch `anthropic.APIStatusError` as `e` and branch on the error type string in `e.type`. Note that `"rate_limit_error"` also covers a monthly spend cap, which is not retryable.

```python
try:
    msg = client.messages.create(...)
except anthropic.APIStatusError as e:
    if e.type == "rate_limit_error":
        notice = "Rate limit or spend cap reached"
    elif e.type == "overloaded_error":
        notice = "The API is overloaded"
    else:
        raise
```